**Support reply: requesting a very long analysis from Claude without an HTTP timeout**

Thanks for sending the script. It calls `client.messages.create()` in the Anthropic Python SDK with `max_tokens=128000`. For requests with large `max_tokens` values, the SDK requires streaming to avoid HTTP timeouts, so the request has to go through `client.messages.stream()`. That call delivers the response as server-sent events, and those events keep the HTTP connection alive while Claude writes.

You mentioned that you would rather not write event handlers. None are needed:

```python
client = anthropic.Anthropic()

with client.messages.stream(
    max_tokens=128000,
    messages=[{"role": "user", "content": "Write a detailed analysis..."}],
    model="claude-opus-5-6",
) as stream:
    message = stream.get_final_message()

for block in message.content:
    if block.type == "text":
        print(block.text)
```

`stream.get_final_message()` is the SDK's message-accumulation helper: it gathers all of the events into one `Message`. That object is identical to the one `client.messages.create()` returns, so the parts of your script that read the result can stay as they are. The final loop sits outside the `with` block and prints `block.text` only for blocks whose `type` is `"text"`.

You also asked about your colleagues' services. The same equivalence holds in their SDKs: the accumulated `Message` matches `client.Messages.New()` in Go, `client.Messages.Create()` in C#, `client.messages().create()` in Java and Rust, and `$client->messages->create()` in PHP. Your TypeScript and Ruby teams call `.stream()` as you do, but their helpers are spelled differently. TypeScript uses `stream.finalMessage()`, and Ruby uses `stream.accumulated_message`.